To confirm what was stored after setting a Claude Enterprise member's individual limit, read the response. It gives the row's `id`, its `created_at` and `updated_at` timestamps, the `scope`, the `amount` in minor units, the `currency` (such as `"USD"`), and the `period`. Together these form the Spend Limits API's `spend_limit` object. This Python SDK example sends just `scope` and `amount`, and its response lists `period` as `"monthly"`. The Enterprise Admin API key needs `write:spend_limits`.

```python
import anthropic

client = anthropic.Anthropic()

spend_limit = client.beta.organization.spend_limits.set(
    scope={"type": "user", "user_id": "user_01AbCdEfGh"}, amount="75000"
)
print(spend_limit.id, spend_limit.amount)
```